**Is there a way to work with my Ideals project from inside Claude?**

Yes. Ideals is available as a plugin in the Claude marketplace, listed at claude.com/marketplace/plugins/vdr-ideals. The listing sums up what it does in one line: "Search, manage, and update your Ideals project from Claude." So the plugin covers three broad kinds of work on an Ideals project: finding things in it, administering it, and changing what it contains. The marketplace page carries an "Add to Claude" link for adding the plugin, and it also lists the individual tools the plugin provides, such as `create_project`, `get_folder_documents` and `get_activity_logs`.